**Q: Cloud tab in VS Code only lists a few of my claude.ai sessions. Bug?**

Probably not. The Claude Code VS Code extension narrows the **Cloud** tab based on the folder you have open. When that folder is a GitHub repository, the tab lists only the cloud sessions that belong to that repository, so sessions from your other repositories are left off.

The **Cloud** tab sits in Session history and in the sessions list, and it's where you resume a session that you started on claude.ai. It was called **Web** before v2.1.333, and resuming from it requires signing in with a claude.ai subscription.